A startup's only operations person is setting up Claude Desktop on 3P (third-party deployments) on Claude Platform on AWS. The engineers have connected many tool servers, and one of them asks him to find the switch that stops every tool definition from filling the context window.

The feature they want is MCP tool search, which loads MCP (Model Context Protocol) tool schemas on demand instead of inlining all of them. He has no switch to flip: tool search is on by default on Claude Platform on AWS. The same is true of Claude Models on Google Cloud (Anthropic managed), should a second team use that provider.

The default differs elsewhere. Microsoft Foundry, for example, has tool search off by default. With tool search on, sessions send experimental request headers and fields to the provider.